The prototype exercise in Anthropic's Founder's Playbook has three steps. The founder defines the single core interaction the solution depends on, directs Claude Code, Anthropic's agentic coding environment, to build only that, and puts the result in front of five people from the validated target profile to try out. According to the guide, what the founder learns in those five conversations determines whether to keep building or go back to the drawing board.